Comparing the Checking Components in Vouch

Vouch, a plugin in the Claude plugin marketplace, includes several components that evaluate something. Four of them are compared here by input and output.

**Claims as input.** vouch-adversary accepts a list of claim objects and verifies them against one or more verification modes. The modes are source, contradiction, cross_reference and temporal. What comes back is the same list of claims, now carrying verdicts, confidence_delta and quotes. vouch-verify is the standalone way to use that adversary: it runs it against a list of Claims and writes verified verdicts. It is meant for use without /vouch-run, the component that executes a whole pipeline, when a JSON file of claims already exists and survival scores should be attached to it.

**A document as input.** vouch-witness measures a target document against a checklist written in markdown. Its output is a witness report with a pass or fail for each section, a severity-weighted score, and follow-up questions that are sourced from the markdown.

**Two candidates as input.** vouch-judge compares a pair of candidates under a named judging criterion and returns a verdict naming the winner. The candidates can be prompts, SKILL.md files, subagent definitions, settings/MCP configs, hooks or pipeline.md files, the last being the files that describe a vouch pipeline's stages.